**Do sessions receive the refresh token?**

*I assumed that after Google sign-in, Claude Desktop hands the refresh token to every session so that it can authenticate on its own. Is that right? And will users have to do something when an access token runs out mid-session?*

Sessions don't get it. With in-app Google sign-in in Claude Desktop on 3P, used with Google Cloud's Agent Platform (formerly Vertex AI), the refresh token remains in the app. For every session, the app trades the refresh token at Google for a short-lived access token and passes that access token to the session. Renewal happens in the background, handled by the app. Users are prompted only if the refresh token itself is revoked or expires, in which case the app shows **Sign in again**.